Four problems can make Anthropic refuse the certificate that the proxy of a Claude Enterprise MCP tunnel presents: an expired server certificate, a certificate of your own that falls short of a requirement, an underscore in a route name, and a certificate authority that isn't active on the tunnel. Frequency in the proxy log tells you whether to look for them. If `tls handshake failed` comes back with every request, go through each cause. One occurrence while the tunnel reconnects is normal.